**How the `/oss-review` skill grades license risk**

The `/oss-review` skill belongs to the ip-legal plugin in Anthropic's claude-for-legal repository. It checks open source license compliance and gives each finding one of four severity levels. The level depends on the license and on the deployment model: SaaS, distributed binary, internal only, or embedded. Copyleft licenses require source disclosure. Strong copyleft (GPL, AGPL) reaches broadly, while weak copyleft (LGPL, MPL) reaches a file or library. Permissive licenses such as MIT mainly require attribution.

🔴 **Critical** covers three situations. The first is strong copyleft in a deployment that triggers it, for example GPL in a distributed binary or AGPL in a SaaS. The second is a non-OSI license that the business model actually conflicts with, such as SSPL while the team is building a managed service. The third is a load-bearing package whose license cannot be determined.

🟠 **High** also has three triggers: weak copyleft with obligations the team hasn't set up for (file-level disclosure, NOTICE requirements), a dual-licensed package where the chosen license is ambiguous, and a license file that says one thing while the headers say another.

🟡 **Medium** applies when a permissive license's attribution requirements haven't been wired into the build, as with a missing NOTICES file or a LICENSE missing from the distribution. It also applies to transitive copyleft, meaning copyleft inside a dependency's own tree, when it may or may not trigger depending on how the library is consumed.

🟢 **Low** is for permissive licenses whose obligations are already satisfied, and for copyleft in a deployment that doesn't trigger it. A GPL library used internally only, with no redistribution, is the skill's example.